An item that sold nothing in the last 7 days but did sell over 28 days may have stopped selling or may have stocked out, so its stock history needs checking before anyone calls it dead. A weekly rate far below the 28-day rate suggests cooling demand or a stockout mid-week, and the check is whether stock was there all week. A rate far above it suggests an upward trend or a single bulk order, which the order detail should confirm. When the rates roughly match, sales are steady and planning uses the 28-day figure. These readings guide Claude in the inventory-planner skill of Anthropic's small-business plugin.